DeleteEnvironment and ArchiveEnvironment are separate operations on an environment in Claude Managed Agents (beta), with different HTTP methods and different results.

```
DELETE /v1/environments/{environment_id}
POST   /v1/environments/{environment_id}/archive
```

The first deletes the environment and answers with status 204. The second moves the environment into a read-only state that is terminal: there is no unarchive, existing sessions continue, and new sessions cannot reference it.